# Design note: a credential inventory for Claude Tag Bundles

**Context.** A Claude Tag Bundle holds the credentials that let Claude work with outside services from Slack, and our systems can add them and rotate their secrets with the Claude Tag API. That API is in beta under the header `experimental-claude-tag-2026-10-21`, and only Claude Enterprise organizations have it.

**Our service is not in the request path.** With a credential for `billing.example.com` in a Bundle attached to a channel, Claude calls the host over HTTPS with a command such as `curl`. Claude Tag lets the request through and attaches the secret, or an access token that it gets by using the secret.

**What we record at creation.** The create response has no secret in it, and its `apc_` ID is needed by later requests:

```json
{
  "type": "bundle_credential",
  "id": "apc_01SvpyRQK3nN6eH9uhRA7n1q",
  "bundle_id": "capp_011CZkZjLP1cWxj5EtMmdgbq",
  "display_name": "Billing API",
  "allowed_hosts": ["billing.example.com"],
  "path_prefixes": [],
  "auth": {
    "type": "bearer",
    "headers": [{ "name": "Authorization" }]
  },
  "read_only": false,
  "last_used_at": null,
  "created_at": "2026-12-10T09:30:12Z",
  "updated_at": "2026-12-10T09:30:12Z"
}
```

For a `bearer` credential, `auth` gives header names without values.

**How we stay current.** Our creation records alone would miss credentials that people add elsewhere, such as in claude.ai. The list call includes those, returns the newest first, and pages automatically when iterated in the Python SDK. A single lookup takes both IDs, the credential's positionally and the Bundle's by keyword:

```python
import anthropic

client = anthropic.Anthropic()

for credential in client.beta.organization.claude_tag.bundles.credentials.list(
    "capp_011CZkZjLP1cWxj5EtMmdgbq"
):
    print(credential.id, credential.display_name)

one = client.beta.organization.claude_tag.bundles.credentials.retrieve(
    "apc_01SvpyRQK3nN6eH9uhRA7n1q",
    bundle_id="capp_011CZkZjLP1cWxj5EtMmdgbq",
)
```